**One shared glossary, three models, three different bills**

A verified biosecurity research group sends the same long glossary ahead of every query and lets scientists pick among several Claude models. The glossary is reused from the prompt cache, which stores repeated prompt content, and the developer expected those reads to cost a tenth of input everywhere.

A tenth is correct for Claude Mythos 5: a cache read is $1 per million tokens against $10 base input. The percentage varies by model, though. Claude Mythos 5.1, Claude Mythos 5.2, Claude Fable 5.1 and Claude Fable 5.2 charge 2.5% of base input. Claude Opus 5.5, Claude Opus 5.6, Claude Sonnet 5.5 and Claude Sonnet 5.6 charge 5%.

In dollars per million cached tokens read, Claude Fable 5.2 comes to $0.20 (2.5% of $8) and Claude Sonnet 5.6 to $0.10 (5% of $2). The estimate needs a separate rate for each model.